**Age restriction blocking an existing Claude account**

*Question:* I've had my Claude account for a while, so I thought any age check would only apply to new sign-ups. Why did the phone app stop me at login with an age message?

*Answer:* Existing accounts are affected too. In the Claude mobile app, the minimum age requirement access restriction can block either action: creating a new Claude account or signing in to one you already have. Anthropic requires everyone who creates or uses a Claude account to be at least 18, and the restriction appears when your device's app store (App Store or Play Store) has identified you as younger than that based on your account information.